**How can I see when someone was blocked from opening a file in Claude.ai?**

Query the Compliance API activity feed, `GET /v1/compliance/activities`, and look for activities of type `claude_file_access_failed`. Each one records that a user was denied access to a file in Claude.ai. The `claude_file_id` field identifies the file, with a value like "claude_file_01HX...". If the user reached the file through an artifact, `claude_artifact_id` names that artifact, and if the route was a project, `claude_project_id` names the project. Both of those fields are optional and can be null. To fetch only these events, use the type filter:

```
GET /v1/compliance/activities?activity_types[]=claude_file_access_failed
```